Adding a flag to a shipped DOCA sample, removing one, or renaming one in a new DOCA-using app is DOCA Arg Parser CLI work. So is wiring the sequence that starts with `doca_argp_init`, continues by registering params, and then reaches `doca_argp_start`. For these hands-on jobs, the NVIDIA DOCA plugin in the Claude marketplace includes the skill named doca-argp.